Unit tests for a courier dispatch service need a check for the moment when Claude's script stops midway and waits for route data. The developer has to know which parts of the API response mark that moment.

The feature is programmatic tool calling on the Claude API, where Claude's code calls a developer's tool from a code execution container (tool version `code_execution_20260120` or later, on a supported model such as `claude-opus-5-6`). A response paused by such a call has three markers:

- `stop_reason` is `"tool_use"`.
- A `container` ID is included.
- A `tool_use` block names the called tool, for example `query_database`, and its `caller` field identifies the code execution run that made the call.

The tests can assert on all three. The service then returns the tool result so that the paused code can complete.